If your workbook must remain in Excel, the fit is Claude for Excel; if it must remain in Google Sheets, the fit is Claude for Google Workspace. Both bring Claude to files kept in those apps. For a tracker, budget, plan, or model that your team builds and updates together with Claude, choose Claude Sheets, the spreadsheet that sits inside Claude itself (beta; Pro, Max, Ultra, Team, and Enterprise plans). An existing file can still move over: import it into Claude Sheets, and export it as .xlsx.